Claude Duet doesn't have access to a user's full card or bank account numbers when it pays with Link, according to the Claude changelog entry of October 21, 2026. Link is Stripe's digital wallet, and in this beta feature Claude Duet pays for approved purchases with a one-time card limited to the amount the user approved.